**Where do I switch on OpenTelemetry API tracing for the Claude API?**

*I've been hunting for something to put in my application code and found nothing.*

API tracing, where the spans come from the Claude API, isn't the option that you set up in application code. You enable it by adding a destination, and there are two ways to do that: in the Claude Console or with the Admin API. It requires Admin permission. The same requirement holds if you want API tracing together with SDK tracing, so the combined setup needs Admin too. The code-based setup you were looking for belongs to SDK tracing with the Anthropic SDK, where you install the SDK and register a tracer provider with no special permission.